**Can my app decide when a Claude conversation gets summarized?**

*I run long chats through the Claude API, and I'd like to shrink the history at a moment my code picks, such as when a user finishes a task. Is there something built in for that?*

Yes. On-demand compaction, a beta feature of the Claude API, puts the timing in your application's hands. When you want a summary, you make one request that includes the `compaction` parameter along with the `compact-2026-09-04` beta header. Claude answers that request with a summary of the conversation, and it does not write a normal reply. Your code then continues the conversation from that summary. The request needs a model that supports the feature, such as `claude-opus-5-6`.